**Provenance note: who made "AI Fluency for pK–12 educators" and from what**

The Claude Academy course "AI Fluency for pK–12 educators" came out of a partnership between Anthropic and Teach For America. Research with pK–12 educators informed it, specifically research into their needs, their concerns and their aspirations for adopting AI.

Its base content came from two directions. The first was the AI Fluency Framework Practical Summary Document by Rick Dakan (Ringling College of Art and Design) and Joseph Feller (University College Cork), together with related working documents and research notes. The second was technical and practical content provided by Anthropic. Knowledge about AI in pK–12 education came from Teach For America, which has produced a course for its constituents since 2023 and has worked since 2022 to build AI fluency with and for educators across the United States.

Anthropic's "AI Fluency: Framework & Foundations" course is the foundation that this one builds on. The educator course adapts it to pK–12 work, where AI collaboration carries unique considerations because of limited resources, accountability to multiple stakeholders and the mission-driven nature of the job.

An AI diligence statement accompanies the course. It discloses that Claude assisted the human authors with structural development, resource and exercise design, and drafting, critiquing, editing and rewriting content. The human authors validated the AI-generated and co-created content, made all final decisions and maintain responsibility for the result.

Copyright is held by Anthropic and dated 2026. The license under which the course is released is CC BY-NC-SA 4.0.